**Python skeleton for following a workflow run**

*Do I send my message and then subscribe to events, or the other way around? Python SDK, Managed Agents.*

Open the stream first, then send. In Claude Managed Agents (beta), you follow workflow runs, the background executions of programs the agent writes, on the session's event stream. Enter the stream's context manager, send the `user.message` inside it, then iterate over events and match on `event.type`. Here `client` is your SDK client and `session_id` identifies an existing session.

```python
with client.beta.sessions.events.stream(session_id) as stream:
    client.beta.sessions.events.send(
        session_id,
        events=[
            {
                "type": "user.message",
                "content": [{"type": "text", "text": "Review the files in /contracts."}],
            },
        ],
    )
    for event in stream:
        match event.type:
            case "workflow_run.created":
                print(f"Run started: {event.name}")
            case "session.status_terminated":
                break
```

A full loop also handles `session.status_idle` and tool calls.